**What exactly does Claude Tag send to my gateway when I run the connection check?**

The check in the **Connect a gateway** dialog, part of Claude Tag's Federated agent access, sends an empty `POST` twice. Both requests go to the gateway address itself, with nothing added after the host, so for `https://gateway.example.com` no path is appended.

The two requests carry different tokens and need different answers:

* The token whose subject isn't your organization must be rejected with 401 or 403.
* The token for your **Control subject** must be accepted with a 2xx status.

The check passes only when the gateway gives both answers. Accepting both tokens fails it, and so does rejecting both.